# Walkthrough: letting Claude store a note as a text file

This Java example gives Claude a tool that uploads a short note through the Anthropic Java SDK. A tool class defines the parameters, and the SDK generates the tool's JSON schema from it when the class is passed to `addTool()` on the beta `MessageCreateParams` builder.

```java
@JsonTypeName("save_note")
@JsonClassDescription("Store a note as a text file when the user asks to keep it")
static class NoteUploader {

    @JsonPropertyDescription("The full text of the note to store")
    public String text;
}
```

Left alone, the SDK would name the tool `note_uploader`, the snake-case form of the class's simple name. `@JsonTypeName` replaces that with `save_note`, which is what `toolUseBlock.name()` returns for calls to this tool. The two description annotations work at different levels: `@JsonClassDescription` explains when and how to use the tool as a whole, and `@JsonPropertyDescription` details the one parameter.

When a call arrives, the note exists only as a string, so the in-memory upload pattern fits. The bytes go into a `ByteArrayInputStream`, accompanied by a filename and a content type:

```java
NoteUploader note = toolUseBlock.input(NoteUploader.class);

FileUploadParams params = FileUploadParams.builder()
    .file(
        MultipartField.<InputStream>builder()
            .value(new ByteArrayInputStream(note.text.getBytes()))
            .filename("document.txt")
            .contentType("text/plain")
            .build()
    )
    .build();

FileMetadata fileMetadata = client.files().upload(params);
```

Here `toolUseBlock` is the `BetaToolUseBlock` from Claude's response, and `input(Class<T>)` parses its JSON parameters into an instance of the tool class.